**Q: First step of the RAG flow in the Claude Academy Bedrock course?**

You load the source document and chunk it by section. In the course "Claude with Amazon Bedrock", step 1 of the five-step RAG (Retrieval-Augmented Generation) flow reads the sample report from disk and passes its text to the course's `chunk_by_section` function:

```python
with open("./report.md", "r") as f:
    text = f.read()

chunks = chunk_by_section(text)
```

Chunking means splitting a document into smaller pieces. Section-based chunking breaks the report into its logical sections, and each of those can be processed independently. The resulting `chunks` are the input for step 2, where every chunk is converted into an embedding, a numerical vector representation of its text.